To give the Zoom Campaign SDK native hooks on iOS, the Zoom plugin's virtual-agent example attaches an `exitHandler` and a `commonHandler`, each carrying its own `handle` function, to `window.zoomCampaignSdk.native`. Two conditions gate the assignment: the `zoomCampaignSdk:ready` event must fire on the window, and the check `if (window.zoomCampaignSdk)` must pass. If that object is missing, nothing gets attached. The JavaScript that does this lives in a Swift string called `exitHandlerScript`, which opens with:

```javascript
window.addEventListener('zoomCampaignSdk:ready', () => {
```